**Questions and answers: what people do when they check Claude's work**

*Which Claude Academy resource covers this topic?*
"Anthropic Education Report: How people check Claude's work" covers it. The report is part of the "Collaborating with AI" collection.

*Whom did Anthropic ask, and about what?*
The report put its questions to 129 Claude Academy participants. They were asked what discernment looks like when they work with Claude.

*Where does the word "discernment" come from?*
Discernment is one of the four Ds in the AI Fluency framework, also called the 4D framework. The other three are Delegation, Description, and Diligence.

*What does checking usually involve?*
In most cases, the report found, a person checks Claude's work by verifying it against something external. The finding says "usually", so it describes the common pattern and not every case.

*What gets in the way?*
The biggest barrier that the report identifies is a lack of domain expertise, meaning that the person does not have expert knowledge of the subject that the work concerns.

*What leads people to change how they check?*
Errors caught too late have that effect. According to the report, such errors spur new discernment habits.

*How should these findings be cited?*
Attribute all three to "Anthropic Education Report: How people check Claude's work", and state that they come from asking 129 Claude Academy participants about discernment in their work with Claude.